A progress bar widget handles only the display, and the MCP server running the long job is the side that emits progress. It does so by sending a notification whose method is `notifications/progress`:

```
extra.sendNotification({ method: "notifications/progress", ... })
```

The widget-templates reference of the `mcp-server-dev` plugin's `build-mcp-app` skill gives `extra.sendNotification` as the server counterpart to its long-running progress template, with a pointer to `apps-sdk-messages.md`.